# How to go from forgotten hints to a store-by-store gift list in Claude for Desktop on a Mac

These steps use two extensions, add-ons that give Claude for Desktop on a Mac access to your notes and messages.

1. **Install the extensions.** Add Read and Send iMessages and Read and Write Apple Notes. Together they let Claude search your conversations and notes.

2. **Look for hints before brainstorming.** Having the iMessage extension in place first pays off, because the right idea may already be sitting in a conversation from months ago. Ask something like:

   > Can you search through my notes and messages from the last few months? I feel like my wife mentioned a specific skincare brand she wanted to try, and I think my son texted me about some basketball shoes. Pull out anything that looks like a gift hint.

3. **Describe each recipient.** Give ages, interests, habits and constraints, for example "Mom (65), does crossword puzzles every morning, into bird watching, practical about gifts" or, for a diabetic parent, "no candy." Ask for a shopping list you can reference.

4. **Review the list.** Claude returns it arranged by recipient, with concrete product suggestions, the reasoning behind each choice, and a strategy for the store run that keeps trips to a minimum.

5. **Regroup by store before leaving.** A list sorted by person makes you jump between sections while standing in one shop. Ask Claude to reorganize it by store type, so that everything you need from Target, for example, appears in one place.